Amara became a Member of the Model Context Protocol (MCP) project last month and is good at calming heated threads. She would like to do that officially but fears it would sidetrack her goal of becoming a Maintainer. The role that fits is Community Moderator, which handles Code of Conduct enforcement and incidents.

It requires Member status with no further minimum time, so she is not too new. She also needs composure and good judgment in community interactions, discretion and fairness in sensitive situations, and a working knowledge of the Code of Conduct. One Core Maintainer or Lead Maintainer sponsors and approves her. Moderation is a parallel track that she can hold alongside any other role. It is not a prerequisite for technical advancement, and the work counts toward every role, including Maintainer.